The owner of a small bakery dreads the last week of each month, when he pays staff, bills wholesale buyers and tries to work out where the money went. He would like his banking app to do the repetitive part. Qonto, a European banking and bookkeeping platform for businesses, set out to do that in late 2025. Its 15-person AI Lab built AI agents into the Qonto app that take over repetitive financial admin: preparing payroll transfers, drafting invoices and answering questions about the numbers. According to Anthropic's case study on Qonto, the agents' most complex work runs on Claude, which Qonto accesses through Amazon Bedrock, with AWS as the partner. The agents prepare the work, and the customer gives final approval before money moves or an invoice is sent.